**Q: I want to build Zoom co-browsing into our support site and I'm not sure what comes first. Do I begin with the agent screen, the customer page or the server?**

Of those three, the server comes first. The customer support co-browsing guide in the partner-built Zoom plugin (GitHub repository anthropics/knowledge-work-plugins) orders the next steps for a Zoom Cobrowse build like this:

1. Review the Get Started Guide.
2. Set up the auth server using JWT authentication.
3. Integrate the customer page.
4. Deploy the agent portal.
5. Test privacy masking.

In the guide's architecture, the auth server generates the JWTs (signed tokens), logs sessions and tracks agents. Privacy masking, the final step, is the feature that hides sensitive customer data from the agent.